**Q: A colleague keeps saying Claude's CMEK feature "wraps" things. What gets wrapped, and which key touches my stored data?**

Data keys get wrapped, and those data keys are what encrypt your stored data. Anthropic's customer-managed encryption keys (CMEK) work in two layers, a design called envelope encryption. In the inner layer, Anthropic encrypts your stored data with data keys. In the outer layer, your own key encrypts those data keys, and "wrapping" is the name for that step.

Your key sits in your key management service (KMS). When Anthropic needs to write or read stored data, it asks your KMS to wrap or unwrap a data key. Your key therefore acts on data keys, and the data keys act on the data.